**When a Claude dream's token totals are settled**

Recording how many tokens a dream used calls for knowing when the numbers are final. For a dream in the beta Claude Dreams API, which reorganizes a memory store using past sessions, the totals are fixed when the job ends as `completed` or as `failed`. A canceled dream gives no such guarantee, and a figure read just after the cancel may differ from one read later. These totals live in the dream's `usage` object, whose type name is `BetaDreamUsage`.